Code that handles a failed request for an RBAC Group's Claude Code managed settings can look at `error.details.error_code` in the response body. An HTTP 404 may carry `rbac_group_managed_settings_not_found`, and an HTTP 400 may carry either `cmek_key_disabled` or `cmek_feature_unsupported`. The Claude API's general HTTP errors are possible as well. These codes belong to Get RBAC Group Claude Code Managed Settings, an endpoint that is in beta and restricted to Claude Enterprise organizations.